Oskar develops on a small laptop and has crammed model, folder, spending and time into one long strip under his Claude Code prompt. It has become hard to read, and he wonders whether he is limited to one row.

He is not. The Claude Code status line, the bar that displays whatever a configured script prints after receiving JSON session data on stdin, can show multiple lines. Each `echo` in Bash, `print` in Python or `console.log` in Node.js creates a separate row, so splitting the display only takes a second output statement.

```bash
#!/bin/bash
input=$(cat)
MODEL=$(echo "$input" | jq -r '.model.display_name')
DIR=$(echo "$input" | jq -r '.workspace.current_dir')
COST=$(echo "$input" | jq -r '.cost.total_cost_usd // 0')
COST_FMT=$(printf '$%.2f' "$COST")

echo "[$MODEL] 📁 ${DIR##*/}"
echo "💰 $COST_FMT"
```

This Bash script, which uses `jq`, puts the model and folder on the first row and the estimated cost on the second.